**Q: Which calls turn on alpha channel mode in the Zoom Windows Meeting SDK, and how can I tell it worked?**

Alpha channel mode, which provides a mask for removing participant backgrounds, is controlled through `IMeetingVideoController`. It requires being the meeting host with a raw streaming token. The Zoom plugin's raw video capture guide gets the controller from the meeting service, checks `CanEnableAlphaChannelMode()`, and then calls `EnableAlphaChannelMode(true)`, which returns `SDKERR_SUCCESS` on success. `IsAlphaChannelModeEnabled()` reports whether the mode is currently on.

```cpp
IMeetingVideoController* videoCtrl = meetingService->GetMeetingVideoController();

if (videoCtrl->CanEnableAlphaChannelMode()) {
    SDKError err = videoCtrl->EnableAlphaChannelMode(true);
    if (err == SDKERR_SUCCESS) {
        std::cout << "[ALPHA] Alpha channel mode enabled" << std::endl;
    }
}

bool isEnabled = videoCtrl->IsAlphaChannelModeEnabled();
```